Fatima trains new warehouse supervisors and wants a brief animated piece on how shift handovers work. She has no conversation with Claude under way, and she would prefer to begin from a template.

Claude Motion gives her that starting point through the **Artifacts** tab. Motion is the beta feature on Team and Enterprise plans that turns content into short animations, and each animation is an artifact made from the Motion template. Creating one from the tab takes three steps:

1. Go to the **Artifacts** tab.
2. Select a Motion template.
3. Describe the animation she wants.

In the third step, Fatima might write that the piece is for new supervisors, will play in the training room and should last about 45 seconds. Asking for an animation in any chat is the other route, and either way the finished animation is saved in **Artifacts**.